# How to log Claude API failures so they can be diagnosed later

A log line holding only the HTTP status loses information, because one Claude API error type can travel with more than one status. Record four things: the status, the error type, the request ID and the `x-should-retry` header. This Python function takes the status, the response headers and the parsed JSON error body:

```python
def failure_record(status, headers, body):
    return {
        "status": status,
        "type": body["error"]["type"],
        "message": body["error"]["message"],
        "request_id": body.get("request_id"),
        "should_retry": headers.get("x-should-retry"),
    }
```

**Step 1: store the type beside the status.** A 500 is listed as `api_error`, an unexpected fault inside Anthropic's systems, yet it can carry `timeout_error` when the server's time limit is reached before the response begins. That type is the one listed for 504. Similarly, `invalid_request_error` usually accompanies a 400 for bad format or content, but the API might attach it to other 4XX codes missing from its list of errors.

**Step 2: store the retry header.** A 500 whose `x-should-retry` value is `false` should not be sent again.

**Step 3: store the request ID.** Support needs it when an `api_error` persists.

**Step 4: log streams separately.** Repeated `timeout_error` entries on long Messages API requests call for the streaming Messages API, which delivers output as server-sent events (SSE). A stream can fail after the 200 status has been returned, outside the standard status-code handling, so the function above would never be called for it. The Claude SDK leaves such errors unretried, and your stream-reading code has to catch and log them.